**I take it a pilot post-mortem in Anthropic's retail guide means more than reading the final numbers?**

It does. Anthropic's Enterprise AI Transformation Guide for Retail recommends a post-mortem, a review of what unfolded and why, once each pilot concludes. Quantitative results are one part. The guide also asks for qualitative insights: unexpected benefits that users discovered, friction points that emerged in practice, and workarounds teams invented when the technology didn't fit their workflow. Technical review should probe system reliability, integration challenges, data quality surprises and infrastructure needs that appeared only under real-world conditions. On adoption, it asks why some teams embraced the technology while others quietly resisted. The guide says to document these learnings systematically, as they become the foundation for scaling successful pilots.